Value under real conditions, rather than mere interest, was the test that Thomson Reuters CTO Joel Hron said his company applied in its pilot. Meeting that test meant letting teams work with their live spreadsheets and documents instead of sandbox examples. For that reason Thomson Reuters linked real systems such as Microsoft 365, from the outset, to the tool being evaluated: Anthropic's Cowork.